A Slack channel can use Claude Tag and still show $0.00 on the usage page, `claude.ai/admin-settings/usage/claude-tag`. This happens when a promotional credit pays for the usage, since that page doesn't count covered usage. To find what each channel has consumed this month at list price, with the covered portion included, open `claude.ai/analytics/claude-tag`, go to the **Spend by channel** table, and read the **List price** column.